The sampling parameters `top_k`, `top_p` and `temperature` must be absent from a request body sent to Claude Sonnet 5.6. Their presence alone causes a 400 error, default values included. Delete them when migrating from Claude Sonnet 4.6, Sonnet 4.5, Sonnet 4 or Haiku 4.5, and steer the model through the prompt. The rule is looser on API versions before `2026-10-21`: there the error appears only for a non-default value, or when `temperature` and `top_p` are sent together.